# How to feed Claude Code's self-hosted Agent Proxy from another secret manager

The self-hosted Agent Proxy can keep credential values on its own side, listed in its secrets file, where each entry's `material` field names the value's source. It reads AWS Secrets Manager and Google Cloud Secret Manager directly. When the proxy runs on a VM and your secrets live in any other manager, you write a root script that copies each secret into a file. (In Kubernetes, use your own sync to keep a Secret current instead.)

1. **Limit the identity.** Have the script sign in as the VM's own identity. Allow that identity to read the needed secrets and nothing else, since every process on the VM can use it.
2. **Prepare the directory.** Create `/run/agent-proxy-secrets` with mode 755, owned by `root:root`.
3. **Write each value safely.** Under `umask 077`, make a temporary file in that directory, write the value, and move it to `/run/agent-proxy-secrets/<id>`. The final file has mode 600 and belongs to the proxy's account. Never log a value.
4. **Sort failures into two kinds.** If the error means "try again later", a timeout for example, leave the last file alone. For any other error, such as a deleted or disabled secret, remove the file so the proxy stops sending a revoked secret.
5. **Schedule it.** Make root the script's owner and give it a root service of its own. Run it at boot before the proxy starts, then on a timer. Don't launch it from the proxy's unit.
6. **Point the proxy at the files.** Set each entry's `material` to `file:/run/agent-proxy-secrets/<id>`.

Choose the timer interval knowing that a rotated-out or revoked value can stay in use for up to one interval, and longer while fetches keep failing with "try again later" errors.